**What makes a Managed Agents tool client shut down cleanly?**

Either the turn is over or the session itself is. The Python reference loop for Claude Managed Agents (beta, Python 3.11+, `anthropic` 2.19.0+) considers a turn over when the session went idle for a reason other than `requires_action` and no `user.message`, `user.define_outcome` or `session.status_running` came after that `session.status_idle`. It then stops whatever prompts or tool runs are left:

```python
for task in tasks.values():
    task.cancel()
```

The same cleanup follows the second exit, found while connecting, when `sessions.retrieve(session.id).status` equals `"terminated"`.